A status of `"verified"` on a Claude Security plugin scan does not extend to readings from researchers who failed to return, and the report has to say so when that happens. Any other value of the stamp's `verification.status` gets a plain-language explanation and advice on what to do, stated openly rather than buried. These statements, along with the pipeline behind the findings and the votes each one survived, belong in the paragraph headed "What was verified".